**How to make an editor plug-in on Claude Opus 5.6 edit code and skip the small talk**

This plug-in sends code to Claude Opus 5.6 through the Claude API. Prefill, a partial assistant message at the end of the request, is unsupported on Claude 4.6 and later models, so all steering happens in prompts.

**Word the built-in buttons as commands.** A button that sends "Can you suggest some changes to improve this function?" is the weaker choice for getting edits. Send "Change this function to improve its performance." or "Make these edits to the authentication flow."

**Cover free-form requests in the system prompt.** Users type what they like, so set a proactive default:

```text
<default_to_action>
By default, implement changes rather than only suggesting them. If the user's intent is
unclear, infer the most useful likely action and proceed, using tools to discover any
missing details instead of guessing. Try to infer the user's intent about whether a tool
call (e.g., file edit or read) is intended or not, and act accordingly.
</default_to_action>
```

**Remove lead-in sentences.** A preamble is introductory text before the real answer. One system prompt instruction targets it:

```text
Respond directly without preamble. Do not start with phrases like 'Here is...', 'Based on...', etc.
```

XML-tagged output, structured outputs and tool calling are the other three ways to avoid it. Strip any stray preamble after the response arrives.

**Recover from interrupted output.** If the plug-in's error handling can repeat the call with no UX penalty, retry it. Otherwise send a user message that contains the last text received:

```text
Your previous response was interrupted and ended with `[previous_response]`. Continue from where you left off.
```